**I was about to add async tools to my agent's params in Go. Where is that switched on in Managed Agents?**

Enable it when you create the session. In Anthropic's Go SDK, the `AsyncTools` field belongs to `anthropic.BetaSessionNewParams`, the struct you pass to `client.Beta.Sessions.New`. It is a union, and you select the enabled variant by pointing `OfEnabled` at an empty struct:

```go
session, err := client.Beta.Sessions.New(ctx, anthropic.BetaSessionNewParams{
    Agent:         anthropic.BetaSessionNewParamsAgentUnion{OfString: anthropic.String(agent.ID)},
    EnvironmentID: environment.ID,
    AsyncTools: anthropic.BetaManagedAgentsSessionAsyncToolsParamsUnion{
        OfEnabled: &anthropic.BetaManagedAgentsSessionAsyncToolsEnabledParams{},
    },
})
```

`OfEnabled` is not given a boolean. It takes `&anthropic.BetaManagedAgentsSessionAsyncToolsEnabledParams{}`. The example assumes a Claude Managed Agents agent and environment that already exist, and `err` should be checked afterwards.